**Claude Code 2.1.2: large outputs saved to disk**

Claude Code 2.1.2 changed what happens when a command or tool produces a lot of output. Large bash command outputs are saved to disk instead of truncated, which allows Claude to read the full content. Large tool outputs are likewise persisted to disk instead of being cut short, and the complete output is accessible through file references.